The lifetime of a client assertion, the JWT with which a Linked billing (beta) back end authenticates to `auth.claude.com`, should be kept short. Its upper bound is the issuer's maximum lifetime, which is 1 hour by default. The risk behind this advice is interception: whoever captures a client assertion is able to use it for as long as it hasn't expired.